**Missing weights in a Binder Gauntlet cluster job**

Binder Gauntlet's cluster setup (anthropics/life-sciences) bakes each design tool's weights into the container image so no job downloads anything. Its troubleshooting table covers a tool that cannot find those weights or tries to download them. The likely cause is that the weights path inside the image differs from what `TOOLS.md` says, or that the tool defaults to fetching. The fix is to correct `TOOLS.md`, the file recording how each tool is called, and point the tool's weights or cache variable at the baked-in path.